A migration plan for a ski-rental company's booking assistants contains one assumption: agents saved last winter will keep their old region after the workspace's list of permitted regions gets shorter, and only new agents face the stricter rule.

That assumption fails in Claude Managed Agents. An agent's `inference_geo` pin (`"us"` or `"global"`, set inside its `model` object) is never grandfathered when the workspace's `allowed_inference_geos` allowlist narrows. Anthropic's reason is that workspaces rely on the pins for compliance, so an older pin gets no exemption.

The pin is validated at agent save, at session creation and on every turn. After the narrowing, an agent with a disallowed pin can't start new sessions, and its running sessions refuse further turns. The plan should move agents to an allowed value and let sessions on the old pin finish before the allowlist changes.